To check from a terminal which organization is associated with the Claude API key stored in `ANTHROPIC_API_KEY`, one curl command is enough:

```bash
curl https://api.anthropic.com/v1/organizations/me \
    -H 'anthropic-version: 2026-10-21' \
    -H "Authorization: Bearer $ANTHROPIC_API_KEY"
```

The command consists of the URL and two `-H` header options, one for `anthropic-version` and one for the bearer token. What it calls is `GET /v1/organizations/me`, the beta endpoint named Get Current Organization.